`/debug` is the diagnostic command of the Claude for Microsoft 365 Install plugin, which provisions direct cloud access for the Claude Office add-in. It diagnoses deployment issues. The plugin's listing on claude.com names three examples of such issues: stale config, connect failures, and a missing add-in. It sits alongside `/access-policies`, `/bootstrap`, `/consent`, `/entra-app` and `/export-data`.